# How to build the newsletter-archiving action

The email-agent demo in Anthropic's `claude-agent-sdk-demos` repository includes an example action template, `archive-old-newsletters.ts`, in its TypeScript Actions Specification (v2). An action template exports a `config` and an async `handler(params, context)` that runs when a user clicks a button in chat. This one clears old mail from TechCrunch, Morning Brew and Hacker News.

**Step 1: declare one optional parameter.** Give the template the id `archive_old_newsletters` and this schema:

```typescript
parameterSchema: {
  type: "object",
  properties: {
    daysOld: {
      type: "number",
      description: "Archive newsletters older than this many days",
      default: 30
    }
  },
  required: []
}
```

**Step 2: repeat the default in the handler and compute the cutoff.** The final line keeps the date portion of the ISO string and swaps hyphens for slashes.

```typescript
const { daysOld = 30 } = params;
const cutoffDate = new Date();
cutoffDate.setDate(cutoffDate.getDate() - daysOld);
const dateStr = cutoffDate.toISOString().split('T')[0].replace(/-/g, '/');
```

**Step 3: search with a Gmail query.** The three sender addresses are joined with `OR`, and `before:` applies the cutoff.

```typescript
const query = `(from:newsletter@techcrunch.com OR from:crew@morningbrew.com OR from:noreply@hackernewsletter.com) before:${dateStr}`;
const emails = await context.emailAPI.searchWithGmailQuery(query);
```

**Step 4: archive each match and report.** The loop passes each email's `message_id` to `archiveEmail` and counts as it goes.

```typescript
let archived = 0;
for (const email of emails) {
  await context.archiveEmail(email.message_id);
  archived++;
}

return {
  success: true,
  message: `Archived ${archived} newsletters older than ${daysOld} days`,
  data: {
    archivedCount: archived,
    daysOld,
    sources: ["TechCrunch", "Morning Brew", "Hacker News"]
  },
  refreshInbox: true
};
```

Setting `refreshInbox: true` asks for the inbox to be refreshed once the action finishes. Searching goes through `context.emailAPI`, whereas `archiveEmail` sits directly on `context`.